The `EnvironmentWorker` constructor, available in the Python, TypeScript, and Go SDKs, is where memory sync is configured for self-hosted Claude Managed Agents sandboxes (beta). It accepts two memory options: the sync interval, which is the shortest gap between syncs, and the deletion setting, which decides whether locally deleted files are also removed from the store. Pass them wherever your code builds the worker, whether that is an always-on process or a webhook handler. The `ant` CLI worker always uses the defaults: a 15-second interval with deletions enabled.